**Preparing a Windows PC for brokered sign-in**

A Windows PC can offer a work account during brokered sign-in from Claude Desktop on 3P only if it is in one of three states: Entra joined, Entra hybrid joined or Entra registered. Conditional Access policies that demand a compliant device add a further condition, namely Intune compliance (or hybrid join) according to what the policy specifies. The broker itself already comes with Windows, under the name Web Account Manager, or WAM.